**Removal order for `cma-sandboxes`**

A `cma-sandboxes` install, which runs Claude Managed Agents self-hosted sandboxes on Kubernetes, is removed in four ordered steps. The order keeps the network policies in place until the last sandbox is gone. The command that deletes `sandboxes` applies to the `gke` platform only, and step 2 is done when the check prints `No resources found in cma namespace.`

```sh
# 1. Stop the dispatcher
kubectl -n cma scale deployment cma-dispatcher --replicas=0
# 2. Delete the warm pool, claims, and on gke the sandboxes
kubectl -n cma delete sandboxwarmpool cma-sandbox
kubectl -n cma delete sandboxclaims --all
kubectl -n cma delete sandboxes --all          # gke only
kubectl -n cma get sandboxes,pods,pvc          # repeat until empty
# 3. Uninstall the release
helm uninstall cma --namespace cma
# 4. Delete the namespace
kubectl delete namespace cma
```